# Handover letter: our Bedrock retention setting and Claude Opus 5.6

To whoever takes over the AWS account,

You will be asked to enable Claude Opus 5.6 on Amazon Bedrock, so here is how its data retention rules meet our setup.

Claude Opus 5.6 is a Covered Model, a category that requires 30-day data retention unless an account qualifies for zero data retention. Neither Anthropic nor AWS has confirmed us for that, so the model runs for us only in a mode that keeps prompts and responses, such as `aws_review`.

We switched retention on in one region to use Claude Fable. The setting isn't tied to that model. It applies across the AWS account in each region where someone set it, so Claude Opus 5.6 prompts and responses there will be retained as well. A project can hold a setting of its own, so check for that too. Where retention is off, Bedrock will reject our Claude Opus 5.6 requests until you turn on 30-day retention by following the instructions on the model's card in AWS's Anthropic model cards.

If zero data retention ever becomes a need, ask the account team whether we qualify, and leave that workload on Claude Opus 5.5 until the AWS or Anthropic account team confirms the account. Eligibility for Enterprise Frontier Safeguards on Amazon Bedrock is one route: it can qualify our own use of the model, and no Amazon S3 bucket is needed. Get AWS to confirm that zero data retention is on before depending on it, and if a bucket is already connected, ask whether this model's data lands there. The Cyber Verification Program has separate requirements.